The combination list in a measured latency search on a Claude API workload is built in steps. A combination is a set of changes switched on together. The first has every change off. The second turns on all kept changes that are not trades, a trade being a kept change that costs quality or money. The rest add to the second, in turn, each trade and each "can't tell" change still in play. Changes that can't run together, such as a message thread and what it excludes, go in alternative combinations and never share one.